**What the Tally plugin is presented as suited for**

Tally, a form-creation plugin in the Claude marketplace, is presented in its listing as a fit for four kinds of form. The listing's wording is "Perfect for surveys, feedback forms, applications, and registrations". These are the use cases it names for a plugin whose stated job is generating form questions from a description that the user writes in plain English.